Kenji's Claude Code mod is supposed to play a recorded voice cue when tests pass. In a cloud session in the Desktop app's Code tab, sound is on and the window has focus, but the cue never plays, and he has been re-exporting the file in different formats by guesswork.

He can get the actual reason instead. The `$.audio.play` call may be rejecting, so he catches the error and passes `error.message` to `$.ui.log`, then fixes whatever cause the message names. One message has a specific remedy. If the text includes the following, the clip needs converting:

```text
the app that shows this session can't play the clip
```

In that case he converts the recording to a PCM WAV file no larger than 1 MiB and triggers it again.